**Cowork's OTel exporter**

The OTel exporter is the part of Cowork monitoring (Team and Enterprise plans) that sends OpenTelemetry events to the organization's collector. By default, Cowork runs it on the user's device, and the events travel over that device's network connection. The collector therefore has to be reachable from users' devices. Sessions that run in the cloud differ, since their events come from Anthropic's servers.